# Pre-launch checklist for an agent that reads outside files

A team is about to ship an agent on Claude Sonnet 5.5 (`claude-sonnet-5-5`) that opens documents from outside sources. Sonnet 5.5 has preserved thinking, so each thinking block it returns is tied to the `system`, `tools`, and messages that came before it. Confirm four things before release.

- [ ] **Where do outside documents land?** Any file that the user wouldn't expect Claude to trust travels only inside a `tool_result` block.

- [ ] **What happens when a document turns out to contain injected text?** Suppose the text arrived in a tool result on turn 3 and is discovered on turn 9. The cleanup code deletes it from the history and also deletes every thinking block after turn 3's tool result, where it first appeared. Claude proceeds without that reasoning. The same procedure applies to removing secrets or personal data.

- [ ] **Is the thinking setting accepted?** A prototype ported from a model configured with `thinking: {"type": "enabled"}` gets a 400 error on Sonnet 5.5, as on every model with preserved thinking. Use `thinking: {"type": "adaptive"}`, or send no `thinking` at all for the same behavior. Configurations with `"disabled"` or `"between_tools"` need a check against the types the model accepts.

- [ ] **Has anyone searched for accidental history edits?** Claude Code can do it. Run `claude update`, open the repository that builds the requests, and enter:

```text
/claude-api preserved-thinking-migration
```

A different coding agent can do the review too. Give it Anthropic's guidance on changing tools or instructions without failing the prefix check, and ask it to fix each spot where the code alters `system`, `tools`, or an earlier message from one request to the next.